You will find no Anthropic-defined payload or header format for the request that GitHub sends on a push, even when that push is meant to set a Claude Managed Agents session running. The request travels from a third party to you, so handling it is ordinary application code on your side. Write a route that accepts the GitHub webhook and, inside that route, start the session with `sessions.create()`.